**Q: I came across something called "Nuvemshop Sales & CRO Skills - Automations.app" in the Claude marketplace. It's for Brazilian stores, so I assume the skills are in Portuguese, and that I'd have to use Poptin with it. Is that right?**

Neither assumption matches the listing. Nuvemshop Sales & CRO Skills - Automations.app is a plugin in the Claude marketplace, and its listing describes the contents as "10 English skills for Nuvemshop." The skills are in English, even though their topics include Brazilian shipping by CEP.

As for Poptin, the listing's exact words are "Optional Poptin guidance." The plugin offers guidance on Poptin, and that guidance is marked as optional. In short, you get a set of ten English-language skills aimed at Nuvemshop, with the Poptin material as an extra that you can use or skip.